**Adding `anthropic-beta` header values to a vault credential lookup**

When the Anthropic Terraform provider, currently in public beta, reads a credential from a vault, the `anthropic-beta` header always carries `managed-agents-2026-04-01`, along with whatever is set in the provider's `betas`. Further header values for that particular lookup go in a list of strings on the data source. That list is the `betas` argument, and it is the only optional argument that the `anthropic_beta_vault_credential` data source accepts.

```
betas (List of String)  optional
```